Training an AI chatbot on a company's own documents, help center articles and private data, without writing code, is the job that Chatbase describes for itself in the Claude marketplace. The material a team supplies forms what the listing terms a no-code knowledge base. In that same listing, Chatbase is labeled both an AI customer support platform and an AI agent builder, built for customer service and customer experience work.